"Designing assignments for AI Fluency" is one of the lessons in the Teaching AI Fluency course on Claude Academy. Its audience is educators, and its subject is assignment design: how to build coursework in which students develop AI Fluency and also show that they have it. The lesson combines a video on design principles, assignment types and workload strategies with a hands-on exercise and reflection questions.